**If Claude sends three tool calls in one response, I have to fire them concurrently, right? Mine depend on order.**

No. The Claude API leaves execution order to you for your own tools. When they have ordering dependencies, a valid strategy is to run the batch sequentially and stop at the first failure.

Skipped calls still need an answer. Each `tool_use` block (a tool request from Claude) gets a matching `tool_result`, so mark the ones you didn't run with `is_error: true` and a short explanation:

```json
{
  "type": "tool_result",
  "tool_use_id": "toolu_02",
  "is_error": true,
  "content": "Not executed: the preceding write_file call failed."
}
```

Send these alongside the results of calls that did run, all in the next user message. The computer use and browser use tools are stricter: for them, sequential execution that stops on the first failure is required.